**How to begin an AI transformation, according to Canto CEO Wain Kellum**

Wain Kellum joined the digital asset management company Canto in August 2022 and, as its CEO, has moved it toward an operating model built around agents on Claude. In Anthropic's "Voice of the CEO" interview he was asked what he would tell another CEO about where to begin. The steps below draw on that answer and on one warning he gave earlier in the interview.

1. **Build something yourself.** Kellum's first instruction was: "Start by becoming a builder yourself, because you can't lead a change you haven't felt." He built and shipped his own app before asking the company to work differently.

2. **Treat what comes next as cultural work.** For Kellum this means changing how people work and changing how each leader sees their own job.

3. **Put measurements in place.** Their purpose is to let the company track its progress.

4. **Expect no finish line.** Kellum said the work is never done. Canto wants its AI-assisted areas to keep getting better and more autonomous.

5. **Keep teaching people to build.** Canto wants everyone at the company to become a better builder so they can future-proof themselves. Kellum said he believes the company owes it to its people to prepare them to thrive in the new era of how work gets done.

The warning concerns customers. Kellum holds that the customer experience matters more than efficiency, and he said that Canto would have failed if it over-optimized for efficiency at the customer's expense.